# Deferred approval in the Claude for M365 audit trail

The Claude add-ins for Excel, PowerPoint, Word, and Outlook can send OpenTelemetry traces to a collector that an organization runs. This is available to Claude Enterprise organizations and to direct-provider deployments on Amazon Bedrock, Google Cloud Vertex AI, Microsoft Foundry, or an LLM gateway. On an `agent.tool_execution` span, which records one tool call, `tool.accept_decision` states whether approval was required at the moment the tool started.

Six tools are not held for approval before they start, and the value `deferred` exists for them. They fall into three groups:

| Tools | When the user is asked |
| - | - |
| `execute_office_js` (runs a script Claude wrote) | Only if the script reaches a step that needs approval, such as a document change in "Ask before edits" mode or a mailbox search the user has not yet allowed |
| `set_appointment_recurrence`, `update_writing_style` | Before they write |
| `store_blob`, `present_draft_email`, `present_draft_event` | Never |

The recorded value follows the permission mode more than the tool's effect. In "Ask before edits" and in "Accept all edits", all six usually appear as `deferred`, whether or not anything changed. A script that merely reads cells gets `deferred` just as an editing script does. Under "Skip all permissions" the usual value is `auto_accept`.

That last mode does not remove every approval card. `execute_office_js` can still ask before a mailbox search that has not been allowed yet, or before a step that the add-in treats as a security risk. `set_appointment_recurrence` and `update_writing_style` can still ask before writing. An `auto_accept` value on one of these spans therefore does not show that the user was never asked.